"If I pick nobody here, won't we be locked out of our own key?" A junior developer at a plant-nursery webshop is staring at a list of IAM roles in the AWS KMS wizard while creating a key for the workspace of a garden-advice chatbot.

When creating a customer-managed encryption key (CMEK) for Claude Platform on AWS, the **Define key administrative permissions** step stays empty: select no key administrators and click **Next**. The key policy pasted in later already gives the AWS account full admin control, through this statement:

```json
{
  "Sid": "AccountRootAdmin",
  "Effect": "Allow",
  "Principal": {
    "AWS": "arn:aws:iam::<AWS_ACCOUNT_ID>:root"
  },
  "Action": "kms:*",
  "Resource": "*"
}
```

`<AWS_ACCOUNT_ID>` is the ID of the AWS account that hosts the organization. That policy replaces the wizard's entire policy in the **Edit key policy** step.